**Q: Where does Claude get the account owner from when I ask through the Common Room plugin?**

From CRM data attached to the account's Organization record. For "Who owns this account?", the plugin's account-research skill has Claude request `profiles` and the owner `cf_*` field. The `profiles` property holds the linked CRM records. The `cf_*` fields hold CRM and other custom fields, such as owner, stage and ARR. Their IDs are found with objectType `CustomField`, which is how Claude identifies the owner field to request. The skill counts an ownership question as a targeted question, so the answer is meant to run 1–3 sentences and not a full brief.